**Message to a new teammate: the first and last lines of our Claude scripts**

Hi Sam,

You asked about the parts that surround the API call in our PHP and Ruby scripts: getting the Anthropic SDK loaded at the top, and getting Claude's words onto the screen at the bottom.

For PHP, Composer does the install. Name Guzzle 7 in the same command as the SDK: `composer require "anthropic-ai/sdk" "guzzlehttp/guzzle:^7"`. The script then opens with `require 'vendor/autoload.php';`, and a file named `quickstart.php` starts with `php quickstart.php`.

On the Ruby side, run `bundle init` in the new directory and `bundle add anthropic` to pull in the `anthropic` gem. Put `require "anthropic"` on the first line, and launch with `bundle exec ruby quickstart.rb`.

Now the bottom of the file. The message that the Messages API `create` call returns has a `content` field, a list of content blocks. Our scripts check each block's class and print it when it is a text block. In PHP, import `Anthropic\Messages\TextBlock` and write:

```php
foreach ($message->content as $block) {
    if ($block instanceof TextBlock) {
        echo $block->text . PHP_EOL;
    }
}
```

Ruby fits the test and the print on one line:

```ruby
message.content.each do |block|
  puts block.text if block.is_a?(Anthropic::Models::TextBlock)
end
```

Note that the class has a different path in each SDK: under `Messages` in PHP and under `Models` in Ruby. Before running either script, sign in with `ant auth login` or export `ANTHROPIC_API_KEY`.